**Finding the end date of a claude.ai login in Claude Code**

To learn how long a stored claude.ai login has left, look for a range with an earlier and a later date, such as `Sign-in ends: between 2026-11-20 and 2026-11-23 (2026-11-23T17:04:11.000Z)`. Claude Code prints this `Sign-in` line from v2.1.318 onward. Other credentials produce no such line, and neither does a login whose date is unknown. The shell command that displays it is:

```bash
claude auth status --text
```